**Checking changes to admin scripts that have no build step**

When an edit touches the shell scripts (`scripts/*.sh`, for macOS) or the PowerShell scripts (`scripts/*.ps1`, for Windows) in Anthropic's plugin for pointing the Claude Office add-in at an organization's own cloud, there is no application to compile and no server to start, because the plugin is command-line tooling for administrators. The change gets tested by running the scripts and commands against an isolated, fake home directory. The claude-for-msft-365-install plugin in anthropics/financial-services records this procedure in a skill named `verify`.